The `clean_gone` command of the commit-commands plugin (repository anthropics/claude-plugins-official) gives Claude three steps to execute in a fixed order. The first lists branches to identify any with [gone] status, meaning deleted on the remote but still present locally:

```bash
git branch -v
```

The second identifies the worktrees that need to be removed for those branches:

```bash
git worktree list
```

The third runs a bash loop that removes the worktrees and deletes the [gone] branches.